**We have a sync script and an async worker, and both upload to the Claude API. Sometimes the data is bytes, sometimes a file on disk. Am I looking at four different calls?**

It is one method with one interface. With the Anthropic Python SDK, bytes that are already in memory go in a `(filename, content, content_type)` tuple, and a file on disk goes in as a path:

```python
from pathlib import Path
from anthropic import Anthropic

client = Anthropic()

client.files.upload(file=("file.txt", b"my bytes", "text/plain"))
client.files.upload(file=Path("/path/to/file"))
```

Your async worker uses `AsyncAnthropic`, which has the exact same interface, so both `file` values carry over unchanged. When the async client receives a `PathLike` instance such as `Path("/path/to/file")`, it reads the file's contents asynchronously by itself, and you don't write a separate read step.